**Q: What's the FDA-Clinical-Protocol-Template.md file in anthropics/healthcare, and where does it cover secondary endpoints and safety stats?**

A: It is an asset of the clinical-trial-protocol skill in Anthropic's GitHub repository anthropics/healthcare. The file is a suggested protocol format for Phase 2 and 3 clinical trials funded by the National Institutes of Health (NIH) and conducted under an FDA Investigational New Drug (IND) or Investigational Device Exemption (IDE) application. The topics you want fall under Section 9.4, Statistical Analyses. Its subsections include 9.4.3 Analysis of the Secondary Endpoint(s), 9.4.4 Safety Analyses, 9.4.5 Baseline Descriptive Statistics and 9.4.6 Planned Interim Analyses.